**The `MessageDisplay` hook event**

`MessageDisplay` is a hook event that Claude Code added in version 2.1.152, released May 27, 2026. Hooks attached to this event could act on assistant message text, meaning the text of Claude's replies, as it was displayed. Two actions were available to them: transforming that text or hiding it.